**Forum thread: "My model isn't in autocomplete. Is it unsupported?"**

**Question.** I'm writing a visionOS app in Swift with the beta Claude for Foundation Models package and plan to release with App Attest. The Claude model I had in mind doesn't show up when I type the `name:` argument. Does that rule it out?

**Accepted answer.** A missing constant and a lack of support are separate things. The constants on `ClaudeModel` belong to the package version you installed, and new models get their constants in later releases. Inspect `ClaudeModel` in Xcode for what your copy contains. For an ID that isn't compiled in, you can construct a `ClaudeModel` yourself and give it explicit capabilities, meaning a declaration of what the model accepts.

For comparison, the package supports these models:

- **Fable:** `claude-fable-5-2`, `claude-fable-5-1`, `claude-fable-5`
- **Mythos:** `claude-mythos-5-2`, `claude-mythos-5-1`, `claude-mythos-5`, `claude-mythos-preview`
- **Opus:** `claude-opus-5-6`, `claude-opus-5-5`, `claude-opus-5`, `claude-opus-4-8`, `claude-opus-4-7`, `claude-opus-4-6`, `claude-opus-4-5-20251101`
- **Sonnet:** `claude-sonnet-5-6`, `claude-sonnet-5-5`, `claude-sonnet-5`, `claude-sonnet-4-6`
- **Haiku:** `claude-haiku-5-5`, `claude-haiku-4-5-20251001`

Copy IDs exactly. Two of them, `claude-opus-4-5-20251101` and `claude-haiku-4-5-20251001`, end in a date suffix.

**Follow-up comment.** One detail in the question deserves attention. Because you intend to ship with App Attest, read up on models and data retention before you commit to any entry in that list. For App Attest apps, retention is tied to the model, so the check belongs ahead of the choice.